**I've sat through plenty of online courses and ended up with nothing but notes. Does the Claude science course leave me with anything I can keep using?**

Yes. AI Fluency for Scientists, a beta course on Claude Academy, has you construct three working tools. One is a workspace in which Claude already knows your research, so you no longer need to explain your project each time. Another is an agent that looks for new papers in your field and sends you a report every week. The third is a benchmark made of five tasks, which reveals whether a newly released model performs better on the work you actually do.